**Q: My old Python helper takes the first item in a Claude response's `content` and treats it as the answer. A colleague says that's fragile. What should it do?**

Select the block by its type. In the Anthropic Python SDK, `response.content` is a list of blocks, and blocks other than text, such as `thinking` blocks, can appear in it. This expression returns the first block whose `type` is `"text"`:

```python
response = client.messages.create(
    model="claude-opus-5-6",
    max_tokens=16000,
    messages=[{"role": "user", "content": "Hello"}],
)
text = next((b.text for b in response.content if b.type == "text"), "")
```

Here `client` is an `anthropic.Anthropic()` instance. The second argument to `next()` is the fallback: when the response has no text block, `text` becomes an empty string and no exception is raised.